Prompt caching takes up two lessons in the Claude Academy course "Claude with Amazon Bedrock": one on prompt caching itself and one on its rules. A learner interested in extended thinking, image support, PDF support or citations will find a lesson on each of those in the same place. The module that gathers all of these topics is titled "Features of Claude".